A crossword app generates clues with a shared configuration that sets effort to `max` and switches off the model's thinking. It worked on Claude Opus 4.8. Once the model ID changed to `claude-opus-5`, each request came back with a 400 error.

The cause is a breaking change that arrived with Claude Opus 5 on July 24, 2026. That model has thinking on by default, and it allows this setting only at effort `high` or below:

```json
"thinking": {"type": "disabled"}
```

Paired with effort `xhigh` or `max`, the setting makes Claude Opus 5 return a 400. The developer has two fixes. Removing the setting keeps `max` effort with thinking on. Lowering effort to `high`, `medium` or `low` lets thinking stay disabled.